**Code review: `start-tunnel.sh` for a Claude Enterprise MCP tunnel on Docker Compose**

Submitted script, not approved:

```bash
docker compose up -d
echo "$TOKEN" > data/connect-token
```

**1. Order and permissions.** The connect token, which the tunnel client uses to authenticate to Anthropic, has to be stored before the stack starts. The file needs mode `0400` with owner and group `65532`, which a plain redirect doesn't set. Use this from the deployment directory:

```bash
(
  sudo -v && printf 'Connect token: ' && read -rs TOKEN; echo
  [ -n "$TOKEN" ] && printf %s "$TOKEN" |
    sudo install -m 0400 -o 65532 -g 65532 /dev/stdin data/connect-token &&
    sudo ls -l data/connect-token
)
```

Confirm that the listing has the current time and a size above zero, and only then run `docker compose up -d`.

**2. No renewal job.** This deployment uses the **Your own CA** option, so the `setup renew-cert` command needs a daily schedule, such as a cron entry, with an alert on failure. The job's user must have access to Docker. Only a deployment with its own server certificate goes without this job.

```bash
cd /path/to/mcp-tunnel && docker compose run --rm -T setup renew-cert --output=dir:/data --renew-before=720h
```

**3. Access to Docker.** Count that access as root access when choosing the job's user.

**4. Nothing protects `data/`.** The directory contains the TLS key, the connect token and, with this option, the CA key. Apply file-permission and encryption-at-rest controls and keep an encrypted backup. Storing a new token is one of the events that call for a fresh backup, and a new CA is the other.